**Q: My cleanup script loops over old thread IDs in Claude Managed Agents and interrupts each one. Most calls pass quietly, but some fail with a 400. Why?**

One cause of a 400 is a thread that has already terminated. In Claude Managed Agents (beta), a `user.interrupt` event whose `session_thread_id` names a terminated thread returns a 400 error.

The quiet calls can have a different explanation. Against a child thread (any thread other than the primary) that is idle with the stop reason `end_turn` or `budget_reached`, the interrupt is a no-op and changes nothing.

Have the script skip terminated threads or handle the 400. When listing threads, the `statuses[]` query parameter narrows the results, for example `?statuses[]=running`.